The team behind a tutoring app wants its retained Claude prompts and responses to land in a fresh bucket. Their first idea is to rename the existing block in `main.tf` and rerun Terraform.

For a platform (a company serving Claude to its own customers) offering Enterprise Frontier Safeguards (EFS, in beta) on Claude Models on Google Cloud (Google managed), replacing a bucket follows a set order:

1. Respond to the old bucket's open Safety Cases, which appear when automated review finds possible misuse, and wait until they close.
2. Add a second module block and output to `main.tf` under new names, then run the Terraform commands again.
3. Set up notifications for the new bucket.
4. Sign in as an admin and save the new bucket.

The old bucket must keep working until it expires, since Anthropic still needs it for data stored there.